**Kit MCP: which tools add one subscriber?**

Three of the Kit MCP's tools deal with adding or enrolling a single subscriber in a Kit account through Claude. `create_subscriber` creates the subscriber. `add_subscriber_to_form` adds a subscriber to a form. `add_subscriber_to_sequence` enrolls a subscriber in a sequence. Kit is the email marketing service for creators, and the Kit MCP is its Claude marketplace listing. For many people at once, the Kit MCP lists separate bulk tools such as `bulk_create_subscribers` and `bulk_add_subscribers_to_forms`.